**Q: I'm not a developer, just someone who uses Claude a lot and has far too many passwords. What do I actually get out of signing in with Claude?**

You get one less login to manage. Anthropic describes that as the user benefit of Sign in with Claude, a beta announced on December 16, 2026, in which your Claude account serves as the way to create an account or log in. It holds in two situations: when you're signing up for a new app, and when you're connecting a plugin, which links Claude to an app or tool. The option shows up only where the developer supports it, either in a plugin or on the login page of the developer's own app or website.